**Local data or general computation: which tool Claude should call**

Listing a folder on the user's machine requires access to that machine, while working out a formula does not. The recommended system prompt for Claude API requests with several execution environments divides tasks along that line. Anything touching the user's local system, files or data goes to a client-provided tool such as bash, and general-purpose computation goes to the `code_execution` tool in Anthropic's sandbox. The prompt states this directly:

```text
When multiple code execution environments are available, be aware that:
- Use the code_execution tool for general-purpose computation in Anthropic's sandboxed environment
- Use client-provided execution tools (e.g., bash) when you need access to the user's local system, files, or data
```